An energy utility unlocks its internal prompt library once an employee finishes an introductory Claude course. The developer plans to treat "has a badge" as proof of finishing.

That test gives wrong answers. Some Claude Academy courses have no badge at all, and a badge can be deleted or revoked. Claude Academy is Anthropic's site of courses on using Claude, and the Admin API lists enrollments, one per member and course. Completion is shown by `status.type` being `completed`. In the Python SDK:

```python
import anthropic

client = anthropic.Anthropic()

finished = set()
for enrollment in client.organization.academy.enrollments.list(
    order_by="updated_at", order="asc", limit=1000
):
    if enrollment.actor.type == "user_actor" and enrollment.status.type == "completed":
        finished.add((enrollment.actor.user_id, enrollment.course_id))
```

The utility needs Claude Enterprise without HIPAA readiness enabled, and an Enterprise Admin API key with the `read:academy` scope.